# Choosing a bind address for the MCP Inspector

The MCP Inspector listens on `127.0.0.1` unless told otherwise. Its backend spawns processes, so making it reachable over a network should be something you decide on purpose. Pick the case that matches your need.

**Only you, on the same machine.** Leave the default loopback bind alone.

**A second machine on the LAN.** Bind one specific address with `HOST=192.168.1.50`. No opt-in flag is required. The default origin allow-list, which is the set of browser origins the backend accepts, follows the bind host, so `http://192.168.1.50:6274` works with nothing else configured.

**Every interface, as in a container.** The wildcard addresses `0.0.0.0` and `::`, and any equivalent spelling of them, are refused unless `DANGEROUSLY_BIND_ALL_INTERFACES=true` is set. The Inspector treats the two cases differently because a specific address is a single chosen exposure, while a wildcard opens every interface at once, and DNS-rebinding attacks target that shape. After a wildcard bind, loopback access works immediately, but browsing at a non-loopback address requires listing it in `ALLOWED_ORIGINS`.

**HTTPS without a reverse proxy.** Set `INSPECTOR_TLS_KEY_PATH` and `INSPECTOR_TLS_CERT_PATH`, and the Inspector serves its UI over `https` itself.

| Need | Setting |
| - | - |
| LAN access | `HOST=192.168.1.50` |
| Wildcard bind | `DANGEROUSLY_BIND_ALL_INTERFACES=true`, plus `ALLOWED_ORIGINS` off loopback |
| Built-in TLS | `INSPECTOR_TLS_KEY_PATH` and `INSPECTOR_TLS_CERT_PATH` |

One rule applies to all of these cases: authentication stays on. `DANGEROUSLY_OMIT_AUTH` must not be set on an Inspector that anyone other than you can reach.